`OTEL_RESOURCE_ATTRIBUTES` adds custom attributes, written as comma-separated key=value pairs, to telemetry from Claude Code cloud sessions. Set it wherever the other `OTEL_*` variables for those sessions are set: the server-managed `env` block or the cloud environment's variables. An `export` in the environment's setup script doesn't reach Claude Code, because that script is a separate Bash script that runs before Claude Code launches, and its exported variables end with it.

```json
{
  "env": {
    "OTEL_RESOURCE_ATTRIBUTES": "department=engineering"
  }
}
```